When Claude looks up billing or subscription information in Stripe for someone in a Claude Tag channel, whose access does it use? It uses its own. The credential is one set up for Claude, rather than one belonging to the member who asked or to any other person. This is how the Stripe connector for Claude Tag connects to Stripe.